**Copying the first host's certificate to a single MCP tunnel host**

Copying the first host's certificate is what applies the change when just an added host has a wrong domain or ID on a Docker Compose install of a Claude Enterprise MCP tunnel with a setup-issued server certificate. Before the copy, correct `.env` on that host and, if the ID is new, store a connect token there. The copy goes to that host only. In this case you neither remove the stored domain nor run the setup component.